**Ineligible: read the tooltip**

The **Ineligible** badge comes with its own explanation. The Claude Console can show it on the **Enterprise Frontier Safeguards** card, the card that you select on the Data retention page to turn on this Claude Platform beta for a workspace. The badge's tooltip states two things: why the card is marked that way, and what to do about it.